Interrupting a Claude Managed Agents session does more than halt the agent when a rubric-graded iterate loop (an outcome, begun with `user.define_outcome`) is in progress. The interruption is also recorded on the outcome's evaluation. Apart from a budget pause, where `user.interrupt` is ignored, the client sees `span.outcome_evaluation_end.result: "interrupted"`.